The Claude Code Migration Kit ships a `skill/` directory and a `CLAUDE.md` file. Inside `skill/` is a Claude Code skill that walks the six steps of the migration process. `CLAUDE.md` is the operating manual that Claude Code reads when it is opened in the kit. Installing the skill is optional and uses this command, after which `[kit path]` must be replaced inside the installed SKILL.md:

```
cp -r migration-kit/skill ~/.claude/skills/code-migration
```